Explicit cache breakpoints are `cache_control` markers placed directly on individual content blocks of a Claude Messages API request. They offer more control than automatic caching, which uses one top-level field. They suit prompts whose sections change at different frequencies and cases needing fine-grained control over exactly what is cached. A marked block looks like this:

```json
{
  "type": "text",
  "text": "You are a helpful assistant.",
  "cache_control": { "type": "ephemeral" }
}
```